An agent managing room bookings for a coworking space asks to cancel a recurring reservation. The developer intends to refuse, and she also wants the agent to learn that only next Tuesday's slot should go. Her habit so far has been to refuse and then type a separate follow-up message.

The approval prompt in `ant beta:sessions connect` (`ant` CLI 1.32.0 or later) combines both steps. When the input line reads **Allow tool call?**, three options appear: **Yes**, **No**, and **No, and tell the agent why**. She selects the third and types her explanation.

Whichever option is chosen, the CLI sends it to the Claude Managed Agents session as a `user.tool_confirmation` event. A typed reason travels in that event's `deny_message`, so her note about Tuesday arrives together with the denial.